**Playground in the Claude Console**

Playground is the tool in the Claude Console for running requests against the Messages API, and it lives at platform.claude.com/playground. It took that name on August 18, 2026; before then it was called Workbench. Every Messages API parameter is supported, and built-in templates demonstrate API features such as code execution and web search. For each run, playground displays both the full SDK request and the API response, which helps developers understand the API and build with it.